**Years of agent builds have taught me to bolt on a reviewer step after the turn ends. On Claude Managed Agents, is there a way to get input while the turn is still in progress?**

Give the session an advisor. In Claude Managed Agents, an advisor can be consulted mid-turn, so the input arrives while the work is under way. You configure it inside the `multiagent` configuration with two fields, `type` set to `"enabled"` and `model`:

```
advisor: {type: "enabled", model}
```

Here `model` stands for the model you choose as the advisor. Keep the `advisor` entry nested within `multiagent`, which is set on the agent. The consultations themselves take place in consultation threads.